**Cache diagnostics**

Cache diagnostics is the Claude API feature that shows what changed when prompt caching stops producing reads. It is meant for the case where cache reads, reported in a response's `usage.cache_read_input_tokens`, fall to zero and the reason isn't apparent. Known causes of lost cache reads include a dynamic field such as a timestamp at the top of the system prompt, an edited earlier turn, and a change of tools, thinking, effort, or model.